`/commercial-legal:matter-workspace`, a command in the commercial-legal plugin of Anthropic's claude-for-legal repository, has five subcommands for handling matter workspaces, which keep each client's context separate. `new <slug>` creates a workspace, runs a short intake and writes `matter.md`. `list` prints a table of matters with their status and marks the active one. `switch <slug>` sets the active matter. `close <slug>` archives a matter. `none` detaches from any active matter so that work continues at practice level only.